A developer who calls Claude through Microsoft Foundry, Claude Platform on AWS, Claude Models on Google Cloud (Anthropic managed) or the Claude API can take deprecation and retirement dates from Anthropic's model deprecations page. The one check to make is for an exception labeled with the name of the platform in use, since that is how a differing date is given. These four services share the listed schedule as Anthropic-operated platforms.